A chief technology officer planning next quarter's roadmap wants a real account of how long it took another company to get a language model from trial to live use. Will Jensen, Senior Director of Strategic Projects at the frontline workforce management platform Fountain, gave one in Anthropic's case study. "Implementation was fast and straightforward. We were able to get a working prototype live within a couple weeks and quickly expand to production use shortly after," he said of Fountain's work with Claude. Jensen also addressed the engineering around the model: "Claude's performance reduced the need for complex prompt engineering or fallback systems." This is Jensen's description of Fountain's experience, and he names no particular Claude version in it.